A go-to-market strategy, a financial model and a highly polished pitch deck are three things that, in an AI-native startup, a technically adept founder can easily produce despite having little business knowledge. The reverse case holds as well: production software is now within reach of a person who has an idea but no engineering background. Both claims are made by Anthropic in Chapter 02 of "The founder's playbook: Building an AI-native startup."